# What the Claude Code Read tool can open

Read is the built-in Claude Code tool for opening a file. Given a file path, it returns the contents with line numbers. Beyond plain text, it handles three further kinds of file: images, PDFs, and Jupyter notebooks.

**Images.** PNG, JPEG, GIF, and WebP files come back as visual content that Claude can see. An image file larger than 128 MB is refused. A large screenshot may reach Claude in downscaled form, so fine detail can be missed. The remedy is to ask Claude to crop the region you care about, for instance with ImageMagick through the Bash tool, and then read the crop.

**PDFs.** A short `.pdf` file is read whole. Once a document is longer than 10 pages, Claude reads it in ranges through a `pages` parameter, written like `"1-5"`. Each range covers at most 20 pages.

**Notebooks.** For an `.ipynb` file, Read returns every cell along with its outputs. If the cells total more than 256 KB, or more than the token limit for one Read call, an error comes back instead. From Claude Code v2.1.346, Claude can follow that error by reading a range of cells with `offset` and `limit`. A notebook file over 100 MB is refused.

**Binary formats.** Some extensions are treated as binary and refused, among them `.xlsx`, `.parquet`, `.heic`, and `.zip`. The error directs Claude to another route, such as a shell command or a skill for that file type. Mentioning such a file with `@` doesn't get around the refusal: Claude is given the path, but not the contents.